**We never changed anything from the default setup. What are we actually on, and which parts can we adjust?**

The default option is called "Anthropic managed." It offers Claude's most capable models, with automated safety monitoring run by Anthropic. Sealed Safety Data (encrypted prompts, responses, and model reasoning) is kept in Anthropic-managed storage.

Enterprise Data Controls covers two choices on this option. One is who reviews Safety Cases, the cases that monitoring flags: a small, specialized team at Anthropic, or your own team. The other is which key encrypts the data: an Anthropic-managed key or your key. On Claude Platform, accepting the EFS and Enterprise Data Controls terms gives you both. Staying on Anthropic-managed storage means the workspace isn't on Enterprise Frontier Safeguards (EFS), the beta offering that requires your own bucket.